Someone on a bike-share operations team heard that the C# SDK can run Claude's tool calls round after round without hand-written looping. She wants that for a station-rebalancing assistant, looks through the beta message types in `Anthropic.Models.Beta.Messages`, and cannot find the class there.

The class she needs is `BetaToolRunner`, the helper in the official Anthropic C# SDK for automatic tool execution loops. It is in beta, and it lives in `Anthropic.Helpers.Beta` along with the SDK's other beta helper utilities:

```csharp
using Anthropic.Helpers.Beta; // BetaToolRunner, beta helper utilities
```

Three namespaces have "Beta" in their names and hold different things. `Anthropic.Models.Beta.Messages` has beta-endpoint types such as `BetaMessage` and `BetaTool*`. `Anthropic.Models.Beta` has shared beta constants. `Anthropic.Helpers.Beta` has the helpers, including the tool runner.